# Worked example: one company, three code hosts

Priya is an Owner of her company's Claude organization, which is on the Enterprise plan without zero data retention. That makes the company eligible for Code Review for Claude Code, the Team and Enterprise feature that analyzes GitHub pull requests and posts inline findings. After several acquisitions, the company's code sits in three places.

**The payments team runs GitHub Enterprise Server (GHES), the self-hosted edition of GitHub.** Priya begins setup, and it stops with the message "Public cannot be private." The network team finds that the server's hostname resolves to an address on the internal network. That explains the failure: Code Review reaches a GHES instance over the internet, which requires a publicly routable IP address, and internal or private addresses don't work. The network team updates DNS so the hostname resolves to a public IP. A change to the network configuration with the same result would also have been a valid fix. Priya then retries the setup.

**The mobile team uses GitHub Enterprise Cloud with data residency (.ghe.com).** As an Owner, Priya can handle this one herself. She follows the GitHub Enterprise Server admin setup, the same one intended for GHES, and enters the `ghe.com` hostname.

**The data team builds with GitLab pipelines.** Code Review works on GitHub pull requests, so Priya points this team to a different option: the Claude integration for GitLab CI/CD, which is self-hosted.

Before finishing, she notes for the finance team that Code Review is billed through usage credits, apart from the plan's included usage.